**Claude Code rollout timeline at Money Forward**

Claude Code was rolled out organization-wide at Money Forward in July, and the company hosted a training workshop with Anthropic in August. Anthropic's case study says the tool became essential infrastructure after those two steps. The public channel first created for the trial of the tool became the official Claude Code channel and the most active AI-related channel in the company.